A facilities technician runs a small program on an office machine that has no address reachable from the internet. He wants it to react when Zoom meetings start and wonders whether he must first make it publicly reachable.

The Zoom plugin's guide "Retrieve Meeting Details and Subscribe to Events" (anthropics/knowledge-work-plugins) addresses this in the security row of its comparison. According to the guide, Zoom WebSockets need no exposed endpoint. His program opens the connection to `wss://ws.zoom.us/ws` itself, authenticates with a Server-to-Server OAuth access token, and receives events over it.

Webhooks, by contrast, require a public endpoint plus signature verification. In the guide's webhook example, verification means computing an HMAC SHA-256 with the webhook secret and comparing the result with the `x-zm-signature` header, and requests that fail get a 401. WebSockets fit the technician's machine, though the guide rates their setup as more complex.